**Q: I thought the only way to work out which MCP servers my Claude Desktop Code session uses was to read the config files one by one. Is there really no list?**

There is a list. Claude Desktop v1.40609.0 (2026-08-27) added a view of the session's MCP (Model Context Protocol) servers. Open it by typing this in a local Code session:

```
/mcp
```

The view gathered servers from four places: `.mcp.json`, `~/.claude.json`, plugins, and your claude.ai connectors. It showed live status for them and provided Connect, Reconnect and Re-authenticate actions, so you can deal with a disconnected server or renew its sign-in from the same view. The release described the feature for local sessions.